**Q: Putting together an onboarding checklist for new hires. What are the steps for enabling strict tool use with Claude?**

Three items cover it on the Claude API:

1. **Write the schema.** Describe the tool's parameters as a JSON schema in `input_schema`. It uses standard JSON Schema format, with some limitations on what is supported.
2. **Turn on strict mode.** Add `"strict": true` at the top level of the tool definition, next to `name`, `description` and `input_schema`.
3. **Handle the calls.** When the stop reason is `tool_use`, the `input` of each `tool_use` block strictly follows your schema and the `name` is valid.

One exception belongs on the checklist: the `computer_toolset_20260801` and `browser_toolset_20260801` entries don't accept `strict: true`, and a request that sets it on either is rejected.